**The demo uses Docker Compose and works great, so can I just ship that same setup?**

The quickstart's Compose setup serves a different purpose. It provisions credentials manually and is the shortest path for testing an MCP tunnel locally. For production, MCP tunnels on Claude Platform (research preview) offer two deployment paths:

- **Deploy with Docker Compose** is a hardened single-host deployment, and it works with or without programmatic access.
- **Deploy with Helm** is a Kubernetes deployment with automatic credential management.

Since you like Compose, you can stay with it by following the hardened single-host path. Choose Helm when the tunnel will run on Kubernetes with its credentials managed automatically.